**Surely Anthropic's API handles all the hard limits for my agent loop? I'd rather not write that plumbing.**

It handles one of the three. A hard limit that the model can't see is called a stop, and the Claude API enforces only the token one, `max_tokens`, which applies to a single response. The other two stops are your application's job. A cap on calls per task means your code counts the calls and ends the loop at the cap. A task timeout means your code watches the seconds and ends the task when they run out. So an agent that relies on `max_tokens` alone has each response bounded but has no stop on how many calls the task makes or how long it takes.